Two habits in existing Claude API code deserve a review before the model ID changes to `claude-sonnet-5-6`: seeding the first part of the model's answer, and passing options that tune token selection. Either one may cause Claude Sonnet 5.6 to respond with a 400 error instead of a completion. These habits are called prefill and sampling parameters, and the place to read about them is "Request requirements" in the migration guide: https://platform.claude.com/docs/en/models/sonnet-5-6/migration-guide#request-requirements.